**Review checklist for a rewritten small-business page**

This checklist draws on the content rewrite guide of the seo-ai-visibility skill, which belongs to Anthropic's small-business plugin. Each item can be checked against a finished draft.

**Voice.** Was the shared voice profile read before drafting? The skill tells Claude to read it ahead of writing anything under the owner's name, since owners are trying to get away from pages that sound like a marketing agency produced them.

**Title.** It should stay under about 60 characters, be unique, state what the page is, and begin with what people are searching for. The guide approves of "Commercial HVAC Service in Bergen County NJ | Okonkwo Mechanical" and rejects a version that opens with "Home" and ends in the slogan "Your Trusted HVAC Partner Since 2009".

**Meta description.** This short page summary should come in under about 155 characters, sound like a person, and include a reason to click. Concrete items such as "Tune-ups from USD 89" or "Emergency service 7 days" do that job in the guide's example, whereas a line about "quality service and competitive pricing" does not.

**Question entries.** Where the page lists customer questions, each reply should open with the short answer and then supply the detail. The guide also calls for `FAQPage` schema markup on that part of the page, because the content really is a FAQ.

**Length.** No word count needs to be hit. The instruction is to keep writing until the question is answered and to stop there. The guide attributes the failure of thin pages to their not answering anything rather than to their size, and it says that padding 200 words out to 1,200 with filler harms the page for both human readers and machines.